Outcomes and multiagent orchestration both reached beta in Claude Managed Agents on May 6, 2026. Claude Managed Agents is the fully managed harness for running Claude as an autonomous agent, and all its endpoints had required the `managed-agents-2026-04-01` beta header since its launch on April 8, 2026. The two features were released under that same standard header.